Amara administers Claude API keys for a university research lab. Her script that updates a key has come back with HTTP status 400, and she has already confirmed that the label and status she sent are valid values.

The Claude API's Update API Key endpoint, `POST /v1/organizations/api_keys/{api_key_id}`, lists two specific error codes under status 400: `org_api_key_limit_exceeded` and `workspace_api_key_limit_exceeded`. The code is found in the response body as the value of `error.details.error_code`. The status number is the same for both, so she has to read that field to learn which one she received, the code that begins with `org_` or the one that begins with `workspace_`. Her script should check for both strings by exact match. It should also allow for the general HTTP errors that any Claude API method can return.